`RecordingSession::start()`, a sample method in the Zoom plugin's Meeting SDK Bot (Linux) guide, subscribes to media after raw recording has been turned on. Audio goes through `GetAudioRawdataHelper()`, stored as an `IZoomSDKAudioRawDataHelper`. Video goes through an `IZoomSDKRenderer` made by `createRenderer`, which is set to 720p and then subscribed to the raw video of `activeUserId`:

```cpp
audioHelper = GetAudioRawdataHelper();
audioHelper->subscribe(&audioDelegate, true);

createRenderer(&videoRenderer, &videoDelegate);
videoRenderer->setRawDataResolution(ZoomSDKResolution_720P);
videoRenderer->subscribe(activeUserId, RAW_DATA_TYPE_VIDEO);
```